Cognition CEO Scott Wu, whose company makes the AI software engineer Devin, offered a forecast about how software will be built when Anthropic asked what excited him most. He said the field is pretty quickly getting to a world where people can just work with the specs and diagrams of the product they want, and where "English can be the source of truth of how we build software." Wu called this exciting because far more people will get the chance to build software of their own.